Checking a Managed Agents thread's tool permissions and identity means looking inside its `agent` object, which the beta Get Session Thread endpoint of the Claude API returns. In the example response, the identity reads `"execution_identity": {"type": "service_account"}`. The tool defaults read `"enabled": true` and `"permission_policy": {"type": "always_ask"}` under `default_config`, next to an empty `configs` array. That `tools` entry has the type `agent_toolset_20260401`.